**A fast help box for one topic**

Beatriz is adding a small question box to a concert venue's parking page. Visitors will ask things like "Can I park overnight?", often while standing at the gate, so speed matters.

Searching first fits this feature. In this approach her app runs one search of the venue's help articles, then sends the Claude API one user message with the question and a `search_result` block (a document with its source, title and text) for each article found. Because the box's questions are all about parking, one search finds the right articles. The app sends Claude a single request, so the visitor gets an answer quickly.

The limit shows up when a question needs more than one search. A question covering both parking and ticket refunds might need two kinds of article, and a single search might not find both.